**Digital asset indices and news: three tools**

For index data, a Claude user can turn to two tools named `fetch_index_tick` and `fetch_index_ohlcv`. For news, there is a single tool named `fetch_news`. All three come from the same Claude marketplace entry, whose description lists regulated indices and benchmarks among the digital asset data on offer. That entry is the CoinDesk Data & Indices Connector, titled "CoinDesk" in the marketplace.